Modal appears in the Claude marketplace on claude.com as a connector for Claude. Once added, the Modal connector lets Claude work directly with the user's Modal workspace. The marketplace listing sums up Modal with the line "Train models, build agents, and serve AI applications at scale on Modal," which names model training, agent building and the serving of AI applications as what Modal is used for.